`pursuit-plan`, part of the Humantic AI plugin for Claude, designs a pursuit of one named target account before the first touch. The plan covers five points: why now, who has to move, the way in, the first three touches, and when to walk away. It is among the seven sales skills that use the plugin's Humantic AI connector.